Answering support questions around the clock in a personalized, conversational way, so that human agents are free for the more complex cases, is the job of an AI agent called Fin. The agent runs on Claude, accessed through the Claude Platform. Its maker is Intercom, a Europe-based customer service software company serving more than 25,000 customers, according to Anthropic's customer case study on the company.